**Q: Before I kick off the end-to-end eval in the Claude Cookbook RAG notebook, how long does it take, and can I see how it's doing midway?**

The end-to-end evaluation in the retrieval augmented generation (RAG) guide, published July 2, 2024, covers 100 questions and prints running accuracy along the way. One recorded run, with Claude 3 Haiku generating answers and Claude 3.5 Sonnet judging them, took roughly 6 to 7 seconds per question. About 6.5 minutes in, it printed:

```
Processed 60/100 questions. Current Accuracy: 0.8167
```

Expect different absolute values on current models. Running the evaluations in full may also hit rate limits, depending on your usage tier, so consider skipping the full end-to-end evaluation if you want to conserve tokens.